**I thought built-in commands in Claude Code were untouchable. If I name a skill `usage`, won't it just be ignored?**

A skill can take over a built-in command's name in a local terminal session. There, an enterprise, personal, or project skill can replace the built-in command of the same name, but it doesn't replace that command's aliases. With a project skill at `.claude/skills/usage/SKILL.md`:

```text
/usage   runs your project skill
/cost    still runs the built-in command
```

`/cost` is a built-in alias of `/usage`, so it keeps giving you the built-in behavior after your skill takes the main name.